The `/entity-compliance` command, part of the corporate-legal plugin in Anthropic's anthropics/claude-for-legal repository, declares its accepted flags in an argument hint:

```
[--init | --report [--days N] | --update [--from-report] | --sweep | --audit | --export [--format csv|table]]
```

Six top-level flags appear as alternatives. Three of them carry an optional sub-flag: `--report` takes `--days N`, `--update` takes `--from-report`, and `--export` takes `--format` with either `csv` or `table`.